An analytics vendor ships its report writer to customers who each reach Claude through a different cloud. The team wants interrupted reports to carry on from where they stopped, whichever cloud is in use.

Resumable Messages, which continues a stopped Claude turn with a resumption token, is in beta on these platforms:

- Claude API
- Amazon Bedrock (`bedrock-mantle` and `bedrock-runtime`), but not in AWS GovCloud
- Claude Platform on AWS
- Claude Models on Google Cloud, both Anthropic managed and Google managed
- Microsoft Foundry

On each cloud platform, the vendor sends the beta header `resumption-2026-10-08` in the way that platform accepts beta features. The token also counts toward that platform's request size limit, so the team budgets for it per platform. A customer who uses Amazon Bedrock in AWS GovCloud can't use the feature.